Noor's research-notes app shows blank rows in the middle of some answers. She also wants a "Searched for…" line exactly where a lookup happened, and the two turn out to be connected.

In Claude for Foundation Models, the beta Swift package for the OS 27 betas, a response entry in the session transcript holds segments in the order the model produced them. Prose sits in text segments. An empty segment holds the place of each server-side search, fetch, or code run. She asks the entry which kind she has:

```swift
for case .response(let entry) in session.transcript {
  for segment in entry.segments {
    if let activity = entry.claudeServerToolActivity(for: segment) {
      if case .webSearch(let search) = activity.content { print("Searched for \(search.query)") }
    } else if case .text(let text) = segment {
      print(text.content)
    }
  }
}
```

A call appears as soon as it is issued, and its `outcome` is filled in when the result arrives in the same response.